**A coworker says Anthropic put out something in 2024 that generates prompts for you. When was that, and where did you find it?**

Your coworker means the prompt generator tool. Anthropic released it on May 10, 2024, and it was available through the Developer Console. That date and location come from a reference answer in the evaluation set of the Claude Cookbook's Retrieval Augmented Generation guide, published July 2, 2024, so they describe the product as it stood then. Another reference answer in the same evaluation set named the Developer Console and its prompt generator tool as one of two interactive ways to learn Claude's capabilities, the other being the Claude Cookbooks.